**Sending links from my phone to a Cowork task on my desktop**

*I'm often away from my desk and message my Cowork task from my phone. If I include a few article links, will Claude sit there waiting for an approval?*

It won't wait on those. When a Cowork task runs on your computer in **Manual** mode, Claude fetches without asking all the links in the text of a message that you send to the task from another device, whether that is your phone or the web.

Web search results can also skip the prompt. In some tasks, Claude fetches the pages that its own web search found without asking, but that isn't true of every task. Both points describe the latest version of Claude Desktop, and earlier versions and cloud tasks can differ.